Template statement (1), the first of two compliance wordings in Anthropic's clinical-trial-protocol skill (anthropics/healthcare), says the trial will be carried out in accordance with International Conference on Harmonisation Good Clinical Practice (ICH GCP) and the US Code of Federal Regulations (CFR) applicable to clinical studies. It cites 45 CFR Part 46, 21 CFR Part 50, 21 CFR Part 56, 21 CFR Part 312, and/or 21 CFR Part 812. It adds that National Institutes of Health (NIH)-funded investigators and site staff responsible for the conduct, management or oversight of NIH-funded clinical trials have completed Human Subjects Protection and ICH GCP Training.